**Q: Our MCP tunnel install for Claude Enterprise isn't called `mcp-tunnel`, and we apply raw manifests with `kubectl apply`. How do I adapt the certificate renewal commands?**

Two adjustments cover it.

For the name: unless a step says otherwise, the Helm renewal commands use `values.yaml` and the name `mcp-tunnel`. An install with another install name puts that name in place of `mcp-tunnel` in each step and command, so `kubectl -n mcp-tunnel` takes your install's name instead.

For the tool: installs managed with `kubectl apply` (including Kustomize) or Argo CD follow the Helm instructions wherever the tool has none of its own. These steps apply when you renew a server certificate that you issued yourself.